Rosa runs a small bakery and asked a friend where an AI assistant could go wrong when preparing her staff's pay. She wanted to know whether anyone had written those risks down before she relied on it.

Anthropic's Small Business plugin, in the GitHub repository anthropics/knowledge-work-plugins, includes a skill called payroll-prep, and that skill carries a reference file titled "Gotchas" at `small-business/skills/payroll-prep/reference/gotchas.md`. It covers the mistakes that shortchange a person or double-pay a period. Each entry explains why the mistake matters and sets a bad response beside a good one.

The file treats these mistakes as a different kind of problem from bookkeeping slips. In its words, "Payroll errors are not accounting errors — they land in someone's bank account on Friday."